**Troubleshooting: a Security posture attestation lapsed, but nobody changed a setting**

*Symptom.* The Compliance API's Activity Feed shows an `org_security_control_attestation_updated` activity whose `action` is `lapsed`. Nobody on the team remembers changing anything, or the timestamp does not match any known change.

*What the activity means.* An attestation is saved against a check result or a control's current value. A `lapsed` activity says that the result or value now differs from the one the attestation was saved against, so the attestation ended automatically. A setting change is not required: the current value can change without one, for example when Anthropic rewords it.

*Why the time looks wrong.* The activity can arrive later than the change that caused it. For automatic changes, `created_at` marks when the change was recorded, which can be after it happened. When looking for a cause, include the period before that timestamp.

*Why the two status fields match.* On `lapsed` activities, `status` equals `previous_status`. The `status` is the value that ended, and it can be any of `completed`, `accepted_risk`, or `control_failed`.

*What appears after someone saves again.* A save with the same value after a `lapsed` activity is recorded as `renewed`, where the two status fields also match. An alert that closes only on `attested` will miss it.

*The opposite symptom.* If a lapse was expected and none appeared, check whether the control is manual, because an attestation of a manual control never gets a `lapsed` activity. For other controls, not every change that could end an attestation produces one. An arriving end date does not always get an activity either.